A developer of a recipe and meal-planning app notices new charges from the team's inference provider one afternoon. Traffic was flat and nothing was deployed. The only change was that an administrator had enabled automated session review on the team's self-hosted Claude Managed Agents server, assuming nothing would run until later.

That review is risk detection, which looks for risks in agents' sessions, and it has no waiting period. The first check begins as soon as the administrator clicks **Turn on for all agents** in the console. The check sends the content of recent sessions to the inference provider, and the calls are billed to the team, which fits the timing of the charges. A team enabling risk detection should uncheck any agents it wants left out before that click, and should expect provider charges from that moment.